**The shares list says my team has access, but they don't**

*A colleague shared her own plugin with our group. The Claude Enterprise Plugins API lists the share, so what's broken?*

Possibly nothing. Shares determine who can use a member-owned plugin, and the owner creates them in claude.ai for every member, for a group, or for named members. If your organization has turned off a kind of sharing in its claude.ai settings, shares of that kind keep appearing in `GET /v1/organizations/plugins/{plugin_id}/shares` but grant no access while the setting is off. The list gives no sign of whether that is the case, so check the organization's claude.ai settings.

You can't adjust the share from code, either. The API lists shares and cannot change them; only the owner manages them, in claude.ai.